**Q: I saw a "frontend-design" plugin for Claude Code. Is that a third-party thing, and what is it supposed to do?**

It is Anthropic's own. The Frontend Design plugin (`frontend-design`) sits in the `/plugins` folder of Anthropic's `claude-plugins-official` repository on GitHub, and that folder holds internal plugins that Anthropic develops and maintains. Third-party plugins in the same repository are kept in a different folder, `/external_plugins`, which also holds Anthropic's channel plugins.

As for its purpose, the plugin's README describes it in one line: it "Generates distinctive, production-grade frontend interfaces that avoid generic AI aesthetics." The aim, as the README states it, is frontend code that is ready for production and does not have the generic look associated with AI output.